# Troubleshooting research work with Claude

These entries draw on the advice in AI Fluency for Scientists, a beta course from Claude Academy.

## Symptom: the answers are generic

**Cause:** AIs tend to answer generically unless they have context about your work.
**Remedy:** Give the AI your research, your methods and your goals, and make that context persist between sessions. The course covers both what to supply and how to keep it.

## Symptom: the time savings stop when you leave the chat

**Cause:** A chat depends on you to direct every step, so the AI helps only while you are present.
**Remedy:** Work agentically, which means handing over a whole workflow and learning how to know whether you can trust the result. The course's lessons on this produce a tested skill that does part of your work your way, along with an agent that reports on your field weekly.

## Symptom: you ran a steps prompt and an outcome prompt in the same chat

**Cause:** A steps prompt dictates the method, while an outcome prompt states the desired result. In a shared chat, Claude can see the first answer when it produces the second.
**Remedy:** Run each prompt in its own new chat. If memory is on, turn it off for that chat only before the first message. Afterward, check how much the results overlap and what Claude considered under the outcome prompt that the steps had no room for.

## Symptom: you cannot tell whether a new model helps you

**Cause:** Models are released often, and public scores reveal little about your tasks.
**Remedy:** Build a repeatable benchmark from tasks you care about, so that a check takes minutes, and settle beforehand what you will do when a model proves better.